On Friday the demo for an auction house's remote-bidding app signed in to Zoom without trouble. On Monday Idris, its developer, gets error code 3 from the same Windows build.

Code 3 is `AUTHRET_JWTTOKENWRONG`, the Zoom Windows SDK's result for an invalid JWT (JSON Web Token). The Windows authentication guide in the Zoom plugin, part of Anthropic's knowledge-work-plugins repository, lists four causes. The token may have expired, typically after 24-48 hours; the wrong SDK Key/Secret may have been used to generate it; it may have been generated for a different app; or it may be malformed.

A weekend is long enough for the first cause to apply, so Idris starts with the guide's first fix and generates a fresh JWT from the Zoom Marketplace. Should code 3 persist, he verifies that the SDK credentials match and checks that the token starts with "eyJ" and has two dots.